Getting teammates started in Claude Cowork with the right tools and processes is a matter of handing them skills and connectors in one package, where skills hold task instructions and connectors link Claude to work systems. That package is a plugin. An admin who needs to roll out the organization's standard setup to different roles does so with plugins. Individuals can have Claude look for plugins that suit their role, or have Claude assemble a custom one from their own setup for the team.